**Getting a record of the files a Claude Desktop SSH session touches**

Relying on the SFTP log of an SSH server leaves gaps when tracking file activity in a Claude Desktop SSH session. Claude Code runs on the remote machine and reads and edits files there directly, and some of the files that Desktop reads, saves, and transfers also skip the SFTP service. Neither kind appears in that log. To capture reads and writes, audit file access on the remote machine, using a tool such as `auditd` on Linux.